`environment_archived_error` is the error `type` on a deployment run, the record of one trigger attempt in Claude Managed Agents (beta header `managed-agents-2026-04-01`), when the deployment's environment is archived. No session is created, so `session_id` is `null`, but the IDs, agent version, trigger details and creation time are all still recorded:

```json
{
  "type": "deployment_run",
  "id": "drun_01abc124",
  "deployment_id": "depl_01xyz",
  "trigger_context": { "type": "schedule", "scheduled_at": "2026-05-09T00:00:00Z" },
  "session_id": null,
  "error": { "type": "environment_archived_error", "message": "environment `env_01abc` is archived" },
  "agent": { "type": "agent", "id": "agent_01ghi789", "version": 3 },
  "created_at": "2026-05-09T00:00:01Z"
}
```